Five parts make up the setup conversation for a new user of the law-student plugin in Anthropic's claude-for-legal repository. It opens at Part 0 by establishing whether the user is a student, a grad or other, and whether document storage is available. Where the user is comes next as Part 1, followed by the drill-me vs explain-to-me learning style in Part 2 and strong/shaky/avoid in Part 3. Materials intake closes the sequence as Part 4. The skill that runs it is `cold-start-interview`.